An infrastructure lead named Dana wrote a script meant to stop Claude from changing into an archived folder. It returns `"continue": false`, yet the move goes through every time.

Her script is attached to CwdChanged, the Claude Code hook event that runs when a shell command in the main conversation changes the working directory. Hooks on that event have no decision control, so they cannot block the change. From their JSON output Claude Code uses `watchPaths` and `systemMessage` and throws away `continue`.

What Dana can do from this hook is show a warning:

```json
{ "systemMessage": "Now in the archived folder" }
```

In an interactive session, Claude Code displays that text as a brief terminal notification. It does not reach the SDK message stream, so a program reading that stream will not see it.